**Disabling Claude Code's pull request commands across an organization**

An administrator who doesn't want people to use `/ship` (which opens a pull request, reviews it, and works on feedback) or `/steward` (which skips the review on an open one) can switch both off in Claude Code's managed settings:

```json
{"skillOverrides": {"ship-local": "off", "steward": "off"}}
```

The first key differs from the command name because `/ship` is backed by a skill called `ship-local`. Both keys belong under `skillOverrides`.